# How to Install the Zoom Plugin and Check a Cobrowse Integration's Browser Support

These steps apply to the partner-built Zoom plugin for Claude in Anthropic's knowledge-work-plugins GitHub repository.

**1. Install the plugin.** The `partner-built/zoom-plugin` directory is installed as a local Claude plugin. Its manifest is `.claude-plugin/plugin.json`, and the Zoom MCP connectors bundled with it are defined in `.mcp.json`.

**2. Export tokens if the bundled MCP servers will be used.** Before using those servers, export bearer tokens for the Zoom surfaces that Claude should use:

```bash
export ZOOM_MCP_ACCESS_TOKEN="your_zoom_user_oauth_access_token"
export ZOOM_DOCS_MCP_ACCESS_TOKEN="your_zoom_docs_mcp_access_token"
export ZOOM_WHITEBOARD_MCP_ACCESS_TOKEN="your_zoom_user_oauth_access_token"
```

**3. Choose a slash workflow.** The plugin implements slash workflows as skills under `skills/`. The `/start` workflow takes a Zoom app idea and routes it to the right product and build path, and `/setup-zoom-oauth` helps choose the auth model, scopes and redirect flow for a Zoom app.

**4. Confirm the browser matrix.** For an integration covered by the plugin's cobrowse-sdk skill, the troubleshooting file `browser-compatibility.md` recommends validating the supported browser matrix, which is the list of browsers that the integration is meant to work in.

**5. Test privacy and cookie constraints.** The same cobrowse-sdk troubleshooting file advises testing privacy and cookie constraints, since these may affect cobrowse sessions. This check is named alongside the browser matrix validation as a second thing to do.

**6. Consult the follow-up references.** For more detail, the browser compatibility file points readers to two references, "Features (official)" and "Get Started".